**Q: Which endpoint uploads a file in the Claude API's beta Files API?**

Send a `POST` request to `/v1/files`. That is the Upload File operation of the beta Files API:

```
POST /v1/files
```

The upload path has no `{file_id}` segment, unlike the paths for downloading a file, reading its metadata or deleting it. The HTTP method matters here, because `/v1/files` serves two operations in the beta Files API: `POST` uploads a file, while `GET` on the same path runs List Files. A client that sends `GET` to `/v1/files` is asking for a listing and does not upload anything.